**Getting suggested instructions for a folder that has none**

When a local session in the Code tab of Claude Desktop has nothing under **Instructions**, you don't have to write them from a blank start. Claude can propose instructions from the folder's files. This is part of the **Environment** card's instructions and memory feature, available on Pro, Max, Ultra, Team, and Enterprise plans with Claude Desktop v18.19841.0 or later. With **Instructions** empty, ask for the suggestion by clicking **Draft for me**.